Ownership sits with the organization, not with a Slack workspace, for one group of things Anthropic stores to support Claude's work in Slack. An Owner or security reviewer sorting that stored data into what is a workspace's and what is the organization's should put this group on the organization's side. It consists of the bundles, connectors, and credentials set up for Claude Tag.